Users of a live pair-programming plugin built on Claude Opus 4.7 sit and watch long code edits stream in. The developer likes the model and is willing to pay more to have output arrive sooner.

Fast mode addresses this. It is a research preview that delivers significantly faster output token generation at premium pricing, and it has supported Claude Opus 4.7 since May 12, 2026. Turning it on takes three things: `speed` set to `"fast"`, the model `claude-opus-4-7`, and the `fast-mode-2026-02-01` beta header on the request. These are the relevant request fields:

```json
{
  "model": "claude-opus-4-7",
  "speed": "fast"
}
```

When Claude Opus 4.7 support arrived, its pricing, rate limits, and waitlist access were the same as for Claude Opus 4.6 fast mode. The developer should plan for both the waitlist and the premium price.